Finding a nearby restaurant, a local service professional or another business close by, and then connecting with it, is a task that a Claude user can approach through a marketplace plugin. The one listed for this purpose at claude.com/marketplace/plugins/yelp is the Yelp plugin. A user can add it to Claude from that page, which describes both discovery of local businesses and connection with them.